Daniel handles IT for a veterinary clinic, and the practice manager has asked him what exactly a scam-checking add-on for Claude contains before staff start using it. He wants the names of its tools written down in his notes.

The Norton plugin's listing in the Claude marketplace has a Tools heading with seven entries:

- `cybersafety_scam_check`
- `cybersafety_threat_advisor`
- `product_kb_support`
- `message`
- `email`
- `troubleshooting`
- `recommendations`

Two of the names begin with `cybersafety_`, one is `product_kb_support`, and the other four are single words. Norton's listing describes the plugin as a whole as real-time, AI-powered scam detection backed by the Norton Genie AI assistant, which also answers everyday questions about security, privacy, identity protection, and device performance. Daniel can copy the seven names exactly and attribute that description to Norton.